**Troubleshooting the Claude Managed Agents event stream**

These entries cover the session event stream of Claude Managed Agents, a beta feature (header `managed-agents-2026-04-01`) that gives real-time updates while an agent works.

**Symptom: the first events of a turn never arrive.**
The likely cause is ordering. A stream has no view of anything emitted before it opened, so sending a `user.message` and then connecting creates a race condition. Open the stream, then send.

**Symptom: the stream loop does not end when the agent stops.**
Check the event name. Webhook event types are a separate set from the stream's event types, and some names differ. A loop that waits for `session.status_idled` on the stream is using the webhook name. The stream's name is `session.status_idle`.

**Symptom: response text shows up in chunks, after a pause.**
This is how `agent.message` works. The event is buffered, and the session emits it only after the underlying model request completes. To render text while the model is still generating it, preview responses with event deltas.

**Symptom: events are missing after a dropped connection.**
A fresh stream does not replay what happened while you were disconnected. Combine it with the event history: open the new stream, list the full history to collect the event IDs already seen, then read the live stream and skip any event whose ID came back in that list. If the session uses async tools, also look through the history for tool calls still waiting for your answer, and answer them.